**Design note: a multi-agent harness with Claude Fable 5 as coordinator**

*Goal.* One coordinating model receives a large engineering objective, divides it, and hands the parts to subagents, which are separate agents working on delegated pieces of the job.

*Why Claude Fable 5 coordinates.* It is significantly more dependable than Claude Opus 4.8 at launching parallel subagents and keeping them going. It also reliably maintains communication over time with long-running subagents and with peer agents. Since the objective may take days, long-horizon autonomy matters too: Claude Fable 5 completes multiday, goal-directed runs and holds on to its instructions across long, complex tasks better than Claude Opus 4.8 does. Well-specified pieces benefit from its improved first-shot correctness; early testers described single-pass implementations of systems that once required days of iteration.

*Timing assumptions.* Autonomous runs on Claude Fable 5 can stretch over hours. Even a single hard request can occupy many minutes at higher effort settings, particularly if it involves gathering context, building, and self-verification.

*Resulting decisions.* The harness does not block while a run is in progress. A scheduled job checks on it asynchronously instead. Client timeouts, streaming, and user-facing progress indicators are adjusted for long turns before the migration begins.

*Legacy scaffolding.* Our existing coordinator was tuned for Claude Opus 4.8, and Claude Fable 5 differs in behavior enough that prompts or scaffolding might have to change. Each inherited instruction, tool, and guardrail is reviewed to see whether the more capable model still needs it.